Customer-owned storage in Enterprise Frontier Safeguards (EFS, a beta) on Amazon S3 separates what happens to requests from what happens to data during a write failure. If Anthropic can't write to the bucket holding a workspace's Sealed Safety Data, the workspace's requests still succeed for a grace period that lasts at most 24 hours. Anthropic might start refusing them once that period is over. The unwritten data gets retries for only a limited time, and Anthropic-managed storage is never used as a substitute destination.